**Q: Is there any TypeScript code for the MCP Events extension that I can look at, ideally covering both client and server?**

Yes. SEP-3415 (the MCP Events extension proposal, created 2026-10-05) listed typescript-sdk pull request #3209 as a reference implementation, at https://github.com/modelcontextprotocol/typescript-sdk/pull/3209. It implements the extension on both the server and the client in the official MCP TypeScript SDK, with all three delivery modes: poll, push and webhook. Two cautions apply. The code sits under experimental `ext/events` subpaths, and the SEP described the pull request as still in review. The SEP is preserved as a historical record, so check the pull request for its present state.